# Team Policy: Running `ant apply` by Hand

Our CI applies Claude API resource files after each merge with `ant apply` (`ant` CLI 1.30.0 or later). Manual runs follow these rules.

**Rule 1: Previews are always allowed.** `ant apply --dry-run .` prints the plan, alters no resource and leaves the lockfile unwritten. Our pull request job uses it too. Read the text itself, because the exit code is 0 even for a blocked plan.

**Rule 2: Never apply while another apply is running.** The CLI stops a second run only for the same user, machine and lockfile, so it can't see a colleague's laptop or a CI runner. In GitHub Actions, `concurrency: ant-apply` queues our jobs, and `ref: main` on `actions/checkout@v5` hands a queued job the previous lockfile commit. Check for active jobs before you start.

**Rule 3: Name the lockfile.** A lockfile records resource IDs and the organization and workspace they belong to, and we keep one per workspace. The CLI searches upward from your current directory unless you specify one:

```bash
ant apply --lock-file staging/claude-lock.json staging
```

A lockfile that doesn't match your credentials is refused.

**Rule 4: Ask before `--force`.** The flag applies despite a resource having been changed, archived or deleted outside the files. Confirm that nobody else made changes, since it overwrites those as well.

**Rule 5: `--prune` follows a reviewed deletion or rename.** It removes resources the lockfile still lists but no file declares, archiving them, or deleting them in the case of skills.

**Rule 6: `--upgrade` is a deliberate change.** Skills referenced by GitHub URL hold at their recorded commit until this flag re-resolves them. Set `GITHUB_TOKEN` for a private repository.